On 2026-04-13, a charter was first filed for a Model Context Protocol community group that brings enterprise practitioners together to turn production gaps into problem statements and recommendations for Working Groups. That group is the MCP Enterprise Interest Group, and the charter's changelog records the date with the entry "Initial charter filed".